**Q: How do I test a Claude Code mod that draws a backdrop? And what if my SVG one comes out empty?**

Save the mod under `~/.claude/skills/`, then start a new local session in the Desktop app's Code tab. That tab is where a backdrop, the drawing behind the conversation, appears. A terminal session won't work for the test, because the terminal doesn't draw backdrops. The `$.theme.set` call that sets a backdrop requires Claude Code v2.1.319 or later, and code that names the backdrop with `scene` requires v2.1.323 or later.

If you draw the backdrop with an `Svg` element and it's blank in the Desktop app, check the markup against the backdrop `Svg` limits.